Advisor threads in Claude Managed Agents (beta) are the threads in which an advisor model, consulted by the session's primary thread, produces its guidance. They don't count toward the limit of 25 child threads, yet the session's thread list still includes them. On each one, `parent_thread_id` identifies the primary thread, and the `agent` field takes the advisor form with the model that was configured:

```json
{"type": "advisor", "model": ...}
```